Channel memory is not the recommended home for a review checklist in Claude Tag. For document reviews in Slack, keep the checklist as an actual document that Claude can read, rather than re-describing its contents in the channel's memory. Two locations work: the connected tool where your documents are stored (Google Drive, Notion, or Confluence, for example), or a link to the checklist placed in the channel.